Faster identification of drug candidates and better prediction of trial outcomes are potential benefits of modern AI/ML, but statistical computing systems built on SAS or proprietary languages are often too inflexible to incorporate it. Genomic data presents another outdated constraint: researchers may be required to process it in batches even though contemporary systems manage it in real time. Both observations about the healthcare and pharmaceutical industries come from Anthropic's Code Modernization Playbook.